**Order of operations: cancel, then delete**

*Spotted a typo in the prompt ten minutes after submitting 40,000 requests to Claude. Can I fix the batch, or just delete it while it's in progress?*

Neither works directly. A batch submitted to the Message Batches API cannot be modified, and one that is still processing cannot be deleted in a single step. Cancel it first, and then remove it with this call:

```
DELETE /v1/messages/batches/{batch_id}
```

Cancellation might not take effect immediately, so poll the batch's status after canceling and send the delete request once processing has stopped. To run the corrected prompt, submit a new batch with the fixed requests.